# Seeing your own tools run in a Claude trace

To watch the Messages tool runner at work in OpenTelemetry, set up tracing in the Anthropic SDK. The tool runner is the SDK helper that executes your tools and returns the results to Claude, so its activity happens in your application. The Claude API contributes the server span for each request, nested inside a same-named client span. The SDK supplies the rest: every `anthropic.messages.create` client span, each `anthropic.custom_tool_use` span, and the enclosing `anthropic.messages.tool_runner` span.